`client.messages.create` is the Python SDK call that sends each request in the April 2024 Claude Cookbook recipe "Extracting structured JSON using Claude and tool use". It receives four arguments: `model` (the constant `MODEL_NAME`, set to `"claude-haiku-5-5"`), `max_tokens=4096`, the `tools` list that defines the extraction tool, and `messages` with a single user turn holding the prompt string `query`.

```python
response = client.messages.create(
    model=MODEL_NAME, max_tokens=4096, tools=tools, messages=[{"role": "user", "content": query}]
)
```